`updated_at.lt` and `updated_at.lte` are not available on the Claude Compliance API's `GET /v1/compliance/apps/sessions/remote`, which lists remote sessions (the ones that run in the cloud). The endpoint offers only the lower bounds `updated_at.gte` and `updated_at.gt`, and those function only together with `order_by=updated_at`. Sending an `updated_at` filter under another ordering returns a 400 `invalid_request_error`:

```text
updated_at filters require order_by=updated_at, which takes updated_at.gte and updated_at.gt.
```